**So one of our developers sat staring at Claude Code for five minutes before it retried a request that our Claude apps gateway never answered. Can I make it notice sooner?**

Yes, give Claude Code a first-byte deadline by setting `CLAUDE_STREAM_FIRST_BYTE_TIMEOUT_MS` on your developers' machines. The deadline caps how long the first attempt of a streaming request waits for response headers, so an unanswered request gets retried earlier. With the variable unset, that first attempt can wait 5 to 6 minutes by default, which matches what your developer saw. The version requirement is on the client: the developer's machine needs Claude Code v2.1.307 or later. Keep the deadline above the gateway's longest time to first byte so healthy requests aren't aborted.